`user:update:password`, `user:update:email` and `user:update:status` are the granular OAuth scopes for updating a Zoom user's password, email and status. Alongside them, `user:read:list_permissions` covers getting user permissions and `user:write:profile_picture` covers uploading a profile picture. All five are listed in unsuffixed, `:admin` and `:master` variants in the scopes reference of the partner-built Zoom plugin for Claude, kept in anthropics/knowledge-work-plugins.